# Security scanning of MCP skills in Claude Code

An MCP skill is a skill that an MCP server delivers to Claude Code alongside its tools. Because a skill can direct Claude to run code, Anthropic scans the skills from some connectors before they can be used. Scanning has exceptions and limitations, and whether it happens depends on how the server was connected.

Where scanning applies, it acts as a gate on each version of a skill. A version cannot load until its scan has finished, and a version that fails is blocked. Two groups of connectors pass through this gate. The first is third-party connectors from the Anthropic Directory that you add on claude.ai. The second is custom connectors, for as long as an Enterprise organization keeps security scanning turned on. That switch is in the **Policy** tab or page of **Organization settings**, where it is labelled either **Plugin security scanning** or **Skill and plugin security scanning**.

Both groups share an exception. In some organizations, among them those with zero data retention or customer-managed encryption keys, connector skills load with no scan once an Owner turns on the **Skills over MCP** setting.

Everything outside the two groups is unscanned. The case most easily missed is a Directory server added from the command line with `claude mcp add`. It may be the same server that is listed in the Directory, yet Anthropic does not scan its skills when it is connected this way.

Servers can also change their skills at any time, so a skill that looked harmless yesterday may carry different instructions today. Add only servers you trust.